A bug-triage engineer keeps receiving reports claiming that some code is exposed to strangers, based on a suggestive file name or a line in the manual. Checking them eats her week.

Step 3 of the Early Reachability Audit, a stage of Anthropic's Claude Security plugin, sets a stricter standard. Claude traces forward from each entry point and records the sensitive or complex paths that run before authentication, before a required protocol transition, or without victim interaction. It is told never to assert reachability from file names, docs or configuration intent. The actual code path from the entry point has to be traced and recorded.

Some traces can't be completed. Such an item is unproven: it is excluded from every claim and count, and it is listed separately with what blocked the trace. The engineer can then tell proven paths from open questions and see why each question remains open.